**Q: My understanding is that a Claude Code agent can define its own hooks that apply only to that agent's lifecycle. Have I got that right?**

You have. Claude Code 2.1.0 added hooks support to agent frontmatter, allowing an agent to define PreToolUse, PostToolUse and Stop hooks scoped to the agent's lifecycle. The release extended hooks in other ways too. Skill frontmatter and slash command frontmatter gained hooks support, and hooks gained a `once: true` config. Plugins, which had previously supported only command hooks, could supply prompt and agent hook types from 2.1.0 onward.